**Q: Can a plugin entry in our synced Claude org marketplace point to a separate private GitHub repo?**

Yes, under certain conditions. On Claude Team and Enterprise plans, a github.com plugin source can be private when it has the same owner as the marketplace repository. Organization sync fetches it through the Claude GitHub App.

One exception applies to personal accounts. If that owner is a personal GitHub account and the marketplace was added on or after December 10, 2026, the source must also be in the marketplace repository itself.

A source on your organization's GitHub Enterprise host can be private as well, provided your organization's GitHub Enterprise App is installed on that repository. A github.com source that fails these conditions is fetched without credentials and must be public.